Submission order is not preserved when Claude returns the results of a message batch, so each request needs a label that its result can be looked up by. A recipe site batching one prompt per dish might use labels like `"recipe-17"` and match on them, never on position. In the Anthropic Java SDK for the Message Batches API, the label is the custom ID:

```java
BatchCreateParams.Request request = BatchCreateParams.Request.builder()
    .customId("recipe-17")
    .params(BatchCreateParams.Request.Params.builder()
        .model("claude-opus-5-6")
        .maxTokens(16000L)
        .addUserMessage("Write a short intro for a lentil soup recipe")
        .build())
    .build();
```

That `BatchCreateParams.Request`, with its ID and params, is what `.addRequest(...)` takes.